A drone-survey planning agent ships with an internal runbook written for Claude Fable 5.1: never reword a tool description mid-conversation, feel free to reorder tools, and do not count a model change as an edit. With Claude Fable 5.2 arriving, the team asks whether the runbook needs a rewrite.

Nearly all of it stands. Those rules come from the preserved-thinking prefix check, which verifies that the conversation before a thinking block (stored reasoning) has not changed. Claude Fable 5.2 and Claude Mythos 5.2 follow the same prefix-check behavior as Claude Fable 5.1. A failed check is a 400 with `prefix_mismatch_behavior` set to `"error"` and a `prefix_binding_mismatch` drop with `"drop_block"`.

One entry must change. With the field unset, a failed check on Claude Fable 5.2 or Claude Mythos 5.2 is a 400 on every account, so any step relying on record-only `thinking_mismatch_allowed` entries no longer works.